A team building a bot that migrates old billing scripts has a cheap model doing the edits and a stronger model supplying the plan. Their worry is a long run crashing whenever the stronger model cannot be reached, so they started wrapping every planning step in its own exception handler.

The advisor tool on the Claude Messages API (beta, header `advisor-tool-2026-03-01`) reports such failures differently. It lets an executor model consult an advisor model mid-generation. A failed advisor call does not fail the request. The error arrives inside the result block:

```json
{
  "type": "advisor_tool_result",
  "tool_use_id": "srvtoolu_abc123",
  "content": {
    "type": "advisor_tool_result_error",
    "error_code": "overloaded"
  }
}
```

The executor receives this error and carries on with no further advice. To notice unadvised runs, the team inspects the response for `advisor_tool_result` blocks whose `content.type` is `advisor_tool_result_error` and logs the `error_code`.